Developers who want working examples of Zoom's ready-made video interface can find Zoom sample apps on GitHub for React, Vue.js, Angular and plain JavaScript; the Angular one is github.com/zoom/videosdk-zoom-ui-toolkit-angular-sample. A live demo runs at sdk.zoom.com/videosdk-uitoolkit, and the official documentation is at developers.zoom.us/docs/video-sdk/web/ui-toolkit/. All of these cover the Zoom Video SDK UI Toolkit, which is installed from npm as `@zoom/videosdk-zoom-ui-toolkit`. The partner-built Zoom plugin for Claude collects the links in its pre-built video UI guide.